**`tool_choice: auto` on Claude models without forced tool calls**

`auto` is the default `tool_choice` type in the Claude Messages API, and it lets Claude determine whether to call a tool. It is the setting to keep on models that don't accept forced calls, such as Claude Opus 5.6. Say in the prompt when the tool should be used. Claude Opus 5.6 might still answer without calling it, so check the response for a `tool_use` block, the content block that holds a tool call. In Python, where `response` comes from `client.messages.create`:

```python
called_tool = any(block.type == "tool_use" for block in response.content)
```